# Pre-launch runbook: environment and credentials for a Managed Agents approval service

Run these checks before releasing a Python service built on the Claude Managed Agents reference custom tool loop, the client pattern for tools that your code executes and that may wait for a person's approval.

## Versions

```bash
python --version      # 3.11 or later
pip show anthropic    # 2.19.0 or later
```

Both minimums are requirements of the loop. Release 2.19.0 of the `anthropic` package was the first with permission policies on custom tools.

## Credential exposure

List every script whose call might need approval, and check whether it can use any of these:

- an API key
- a Claude API access token
- a self-hosted worker's cloud credentials

The check exists because the loop treats the first processed `user.tool_confirmation` for a call as the decision without regard to who sent it. That lets another client or an earlier run approve, and lets an allow end an open prompt. It also lets a script holding one of these credentials approve its own call. Remove that access wherever possible.

## Fallback when access cannot be removed

Keep your own record of the user's answer, written before the confirmation is sent. In this sketch, `record_answer` is a function that you write:

```python
async def confirm(call) -> None:
    approved = await approved_by_user(call.name, call.input)
    await record_answer(call.id, approved)
    await send(
        {
            "type": "user.tool_confirmation",
            "tool_use_id": call.id,
            "result": "allow" if approved else "deny",
        }
    )
```

Here `approved_by_user` is your prompt function and `send` is the loop's helper around `sessions.events.send`. Before executing any call whose permission is `ask`, consult the record and run the tool only if it allows the call.